Asking Claude about a report stored as a PDF follows an upload-first order in the beta Anthropic Rust SDK. Build an `Upload` for the file, send it to the Claude API, and use the ID that comes back when you assemble the message:

```rust
let upload = Upload::from_path("report.pdf")
    .await?
    .content_type("application/pdf");
let file = client.files().upload(upload).await?;
let document = DocumentBlockParam::from_file_id(&file.id);
```

The sending is done by `client.files().upload()`, and the reference by ID is made with `DocumentBlockParam::from_file_id()`.